Giving a large language model (LLM) three views of each retrieved chunk, namely heading, summary and full text, is one way to enrich the context in retrieval augmented generation (RAG). The chunks are chosen by searching a vector database with the embedded query and taking the k closest matches, after which the answer is generated from the assembled material. The Claude Cookbook's RAG guide of July 2, 2024 describes this process at Level 2, where retrieval runs against summary-indexed embeddings.